**My app streams every Claude response. How do I turn a logged streaming request into a prompt cache refresh with curl?**

Strip `stream` and zero out `max_tokens` with `jq`, then pipe the result to the Messages API. Streaming has to go because a `max_tokens: 0` request cannot stream.

```bash
jq '.max_tokens = 0 | del(.stream)' last_request.json | \
  curl https://api.anthropic.com/v1/messages \
    -H "x-api-key: $ANTHROPIC_API_KEY" \
    -H "anthropic-version: 2026-10-21" \
    -H "content-type: application/json" \
    --data-binary @-
```

Here `last_request.json` holds the body of the previous request. The headers must match what the original call sent, so add its `anthropic-beta` header if it had one. Run the command within 4 minutes of the previous request's start, and leave the cached prefix untouched.